If an application sends thinking blocks back after an API-written summary and expects the kept turns' thinking to hold, its model choice narrows to four on one AWS platform. One model from each of four families qualifies: Claude Haiku 5.5, Claude Sonnet 5.5, Claude Opus 5.5 and Claude Fable 5.1. That platform is Amazon Bedrock, where compaction and preserved thinking is offered in beta via the Messages API for those models only.